**Q: A coworker told me Claude Haiku 4.5 knows everything through the end of 2025. I'm not so sure. When does its data actually end?**

Your doubt is justified. Claude Haiku 4.5 was trained on data up until July 2025, which is its knowledge cutoff, the date where its training data stops. It may not be aware of events or information from after July 2025, so if you ask Haiku 4.5 about something from autumn or December 2025, it may not have accurate information. Be careful not to mix it up with Claude Haiku 5.5, a different model that was trained on data up until June 2026.